When a busy help desk needs each incoming ticket tagged with one of a few intents, the individual request is easy and the number of requests is large. Claude Haiku 5.5 (`claude-haiku-5-5`) copes with this kind of simple, high-volume classification at `low` effort. A Python developer calling `client.messages.create` on the Claude API gets that configuration by including these two arguments:

```python
model="claude-haiku-5-5",
output_config={"effort": "low"},
```